**Annotated trace: five calls to a TypeScript desktop driver**

This invented run pairs `claude-opus-5-6` with a subclass of `BetaAbstractComputerToolset20260801`, the beta computer toolset class in the Claude TypeScript SDK. The subclass is the driver, meaning the code that operates the desktop. It returns 1280x720 screenshots, and its `confirm` approval callback asks a person before keyboard input. The task is to fill in a spreadsheet cell.

1. **`screenshot`.** The method returns a `BetaScreenshotResult`, built as `{ data: await this.display.pngBase64(), mediaType: "image/png" }`, where `this.display` is the developer's own desktop wrapper. Claude receives one image block. A `zoom` call has the same return type and also yields one image block.

2. **`left_click` at `[1400, 300]`.** The point lies beyond the screenshot's right edge. Input checking can't be left to the SDK, so the driver tests the fields it uses and throws `ToolError`, imported from `@anthropic-ai/sdk/helpers/beta/toolsets`. The message reaches Claude, which can then send a corrected call.

3. **`left_click` at `[640, 300]`.** The driver clicks and returns nothing, and Claude reads the short confirmation `Clicked.` Had the method returned one line of text, that line would follow the confirmation in a separate text block. All tools apart from `screenshot`, `zoom`, and `cursor_position` follow this rule of nothing or a single line.

4. **`cursor_position`.** The method returns a `BetaComputerCursorPositionResult` of `{ x: 640, y: 300 }`. The format Claude reads is `X={x},Y={y}`, here `X=640,Y=300`.

5. **`type`.** The person declines, so `confirm` returns `false`. The call's result is an error with the text `The user did not grant permission to run 'type'. Do not retry it unless the user asks you to.` The run isn't ended by the refusal and carries on.